**Briefing for non-lawyers: from a listed deadline to a recorded filing**

This briefing covers the portfolio skill in the ip-legal plugin of Anthropic's claude-for-legal repository, for users whose Role in the plugin's CLAUDE.md is Non-lawyer.

**What the report shows.** In `/ip-legal:portfolio --report`, an item due within the window lists the action, the due date, the basis for the deadline (for example "5th-6th anniversary of registration") and any agent or docket ID. An item that is lapsed or in its grace period lists the action, the original due date, the grace end date and the status.

**Why recording a filing is gated.** `/ip-legal:portfolio --update` records that a filing or payment was made. The skill treats marking a §8 declaration, §9 renewal, patent maintenance fee payment or international annuity as "filed" as a step with consequences. Its warning reads: "If the record is wrong — missed due date, wrong entity size, wrong specimen of use — the deadline doesn't move, and the asset can still lapse."

**What to do without confirmation.** When the filing hasn't been confirmed with the attorney or foreign associate who made it, or with the registry, the skill says not to record it as filed yet. Take six things to the attorney:

- the asset ID
- the jurisdiction
- the deadline type
- what the IP management system shows
- what you believe was filed and when
- the source of that belief

**Where to find a licensed professional.** According to the skill, the fastest starting point is the referral service of the professional regulator. In the US that is the state bar, and in England & Wales the SRA or Bar Standards Board. In Scotland, Northern Ireland, Ireland, Canada or Australia it is the Law Society, and elsewhere the jurisdiction's equivalent.